So that the generated `./my-agent/` folder does not pollute the root of the anthropics/launch-your-agent repository, the repository's CLAUDE.md directs testers to work inside `test-runs/run-NN/`, a scratch space that git ignores and that can safely be deleted. Two slash commands are used in Claude Code, the first to trigger the skill (project or installed copy) and the second for the close-out:

```
/launch-your-agent
/wrap-up
```